Amazon Bedrock (bedrock-runtime) attaches two conditions to the Resumable Messages beta, which lets an assistant turn on the Messages API pause and finish in a later request. The call has to go through InvokeModel, because Converse isn't supported. It also has to run outside AWS GovCloud, where the beta isn't available. A developer who calls a listed model such as Claude Sonnet 5 through Converse therefore can't use the feature.